Champion-authored skills are the measure that Anthropic's guide "Deploying Claude across your organization" says to track at the end of a Claude Cowork pilot. Champions are the early adopters leading the pilot, and a skill encodes a workflow that others in the organization can inherit. According to the guide, hours saved are not the only sign that a pilot is working; champions starting to write their own skills is the signal. Their count is the leading indicator for the Scale phase, which follows in Months 4-6.